**Assistant prefill on current Claude models**

Assistant prefill means ending a Claude API request with an assistant message so that the model continues that text. None of the current models accepts it: Claude Opus 5.5, Claude Sonnet 5.5, Claude Fable 5.1 and Claude Haiku 5.5 each return a 400 error when the last message has the assistant role. Continuing a cut-off response this way therefore fails on all four. The only model that accepts the technique is the legacy Claude Haiku 4.5, whose model ID is `claude-haiku-4-5`.